Mei, a graduate student, opens a fresh notebook to turn web articles into tidy records with Claude. Her first cell fails because nothing is installed, and she is unsure which packages the work needs.

The Claude Cookbook recipe on extracting structured JSON with tool use, published April 3, 2024, begins with the setup she is missing. It installs three Python packages: `anthropic` for the Claude API client, plus `requests` and `beautifulsoup4`, which its article example uses to download and parse a web page.

```python
%pip install anthropic requests beautifulsoup4
```

```python
import json
import requests
from anthropic import Anthropic
from bs4 import BeautifulSoup

client = Anthropic()
MODEL_NAME = "claude-haiku-5-5"
```

The package installed as `beautifulsoup4` is imported as `bs4`. The `json` module is there for printing results. After these cells run, `client` sends the requests and `MODEL_NAME` selects `claude-haiku-5-5` for the recipe's examples.